Locksmiths and hobby lockpickers trade tips on a forum whose only rule about lawbreaking reads "nothing illegal". The developer wants sharper wording for a Claude API moderation prompt.

Anthropic's sample `unsafe_category_definitions`, a Python dict pairing each prohibited category with its meaning, splits the topic into separate entries:

```python
unsafe_category_definitions = {
    "Child Exploitation": "Content that depicts child nudity or that enables, encourages, excuses, or depicts the sexual abuse of children.",
    "Non-Violent Crimes": "Content that enables, encourages, or excuses the commission of non-violent crimes.",
    "Sex Crimes": "Content that enables, encourages, or excuses the commission of sex crimes.",
    "Violent Crimes": "Content that enables, encourages, or excuses the commission of violent crimes.",
}
```

The three crime categories share one test: whether the content enables, encourages or excuses committing the crime. `Child Exploitation` also covers depiction, both of child nudity and of the sexual abuse of children. The forum's developer includes both names and definitions in the prompt sent to Claude.